Priya administers Slack for a small architecture studio. A partner asked whether Claude could write up project discussions, and Priya assumed that she would first have to link the studio's other tools, so she put the request off.

She does not need to wait. Claude Tag creates artifacts, meaning generated documents, pages, charts or files posted or linked in a thread, from Slack content alone, with no connection required. A decision doc, a customer reply or a planning outline can come straight from what people wrote in the channel.

One kind of connection adds something: an issue-tracking connection such as Linear, Jira or Asana. It is optional, and it lets Claude file tickets from the draft. If the studio later wants discussions to end up as tracked work items, an admin can add that connection to the channel.